Players of a tabletop-campaign companion often pause mid-adventure for hours. To protect the maps and character sheets that the agent writes to `/workspace`, the developer archives that folder after every turn and restores it before the next.

On the `cma-sandboxes` Helm chart, which runs one Kubernetes pod per Claude Managed Agents (beta) session, pauses inside a session don't call for that. A session's pod does stop once the session has been idle for the period in `sandbox.idleTimeout`, which is 30 minutes by default. The `/workspace` volume is separate and survives the stop. When the player returns and sends a message, a pod starts on the same volume with the files in place.

The limit is the session itself: the volume is kept only until the session ends, so anything meant to last longer has to be saved elsewhere.